**I write Vaadin apps in Java. Is there anything in the Claude marketplace aimed at that, and what would it help with?**

Yes. The Claude marketplace lists a plugin called Vaadin Skills, described as skills and tools for building high-quality Vaadin 25 applications with Java/Flow. The listing names five areas of work: theming, visual design, form layout, browserless UI testing, and code review. That review has a narrow target, which is finding workarounds in places where Vaadin already has an API. The stated focus of the plugin is Vaadin 25 and the Java-based Flow way of building applications.